**Follow-up prompts in the reserve review workflow**

Claude Academy's reserve review workflow suggests three follow-ups, each sent to a different tool. The original review conversation with Claude handles the question of whether the 12-24 and 24-36 link ratios (development factors between those months) match NAIC's industry benchmarks. Claude for Excel runs a tail-factor sensitivity once the workbook is clean. Claude for Word drafts the methodology change disclosure after the reserves are locked.